**Q: Claude Code is supposed to flatten root-level `anyOf` schemas, but my MCP tool has vanished. Why?**

Merging isn't unconditional. For an MCP tool whose input schema has `anyOf`, `oneOf`, or `allOf` at the top level, Claude Code normally combines the branches' properties into a single object, because the Claude API won't take those keywords there. In two situations it skips the tool instead:

- It is unable to produce a schema that the Claude API accepts.
- Feature flag fetching is turned on, but the flags have not arrived.

Either way, the reason is written to the MCP debug log. To find out which case you hit, start Claude Code with that log and look for your tool:

```bash
claude --debug=mcp
```